A user who asks for prospects without naming any criteria can be offered default filter suggestions drawn from their ICP, meaning their ideal customer profile. An outreach message, likewise, can have its pitch grounded in that user's specific product and positioning, a part of the message called the value bridge. These two applications of knowledge about the user's company are specified in my-company-context.md, a reference file in the Common Room plugin within Anthropic's knowledge-work-plugins GitHub repository.